Windsor.ai for Social Media, a connector in the Claude marketplace, can change a Google Business Profile in several ways. It can publish, edit or delete posts, reply to reviews, and add or remove photos. It can also update details, categories, services, service areas, attributes, address, hours and open status. Its listing says that Claude asks the user to confirm each change before it runs.